**Q: Porting a latency-sensitive service to Claude Opus 5.6. How do I switch reasoning off like we did on the old model?**

You can't. Adaptive thinking is always on in Claude Opus 5.6, and a Messages API request that includes `thinking: {"type": "disabled"}` is rejected with a 400 error. That holds at all five effort levels, from `low` through `max`. Delete the `thinking` field from the request (the C# and Go SDKs call it `Thinking`) and steer the model with effort, the main control for how much it thinks and what a request costs. In Python:

```python
import anthropic

client = anthropic.Anthropic()

response = client.messages.create(
    model="claude-opus-5-6",
    max_tokens=4096,
    messages=[{"role": "user", "content": "Summarize the benefits of code review"}],
    output_config={"effort": "low"},
)
```

Use `low` where your tests show that quality holds; the recommended starting level on this model is `medium`.